**I keep hearing that TinyFish for Claude can actually do things on a website, like click around and fill in forms, and not only read the text. Is that right?**

Yes. According to its Claude marketplace listing, the TinyFish plugin is meant for automation on real websites. Claude can use it to navigate pages, click through workflows with several steps, and log in to websites and account portals. It can also fill out and submit web forms, online applications, and job applications. The listing adds one more case: extracting structured data that shows up only after someone really interacts with the page, which reading alone would miss.